An ERP administrator who curates the plant's settings file wants to know what changes in it when a colleague approves a floor map. In the save turn of the floor view, the Claude for Manufacturing daily-production-report skill writes the layout into the plant profile at `profile_path`, once there is a yes and a name or role. It goes in under this heading, in the shape of `shared/contracts/floor-layout.md`:

```
### Floor layout - <site>
```

`mapping_status` is `confirmed` only for rows the user confirmed, and `proposed` or `unmapped` for the rest. `Layout version` is incremented. Only that part of the profile is replaced, and every other line stays as it was. The yes given in the setup turn covers this save, so no further approval is asked.